A catering company has Claude turn emailed event requests into orders of a fixed shape, then lets it call a tool that books the kitchen. For malformed output, the developer wrote a repair function that patches missing fields and carries on with the booking.

There is one case where that function must stay out of the way. The Claude API reports why generation ended in `stop_reason`, and the value `schema_enforcement_failed` means the output never matched the schema the developer supplied. The correct handling has two parts: discard the output, and run no tools. In TypeScript, place the check ahead of any parsing or tool execution:

```typescript
if (response.stop_reason === "schema_enforcement_failed") {
  throw new Error("Output did not match the order schema; discarded");
}
if (response.stop_reason === "tool_use") {
  // only here: execute the booking tool and continue
}
```

The value that tells an application to execute a tool is `tool_use`.